Gareth has just added app automation to Claude for his online bicycle-parts shop, and he is staring at an empty message box, unsure how to phrase a first request.

The Zapier connector's listing for Claude suggests four requests to try, each written in ordinary language:

- "When a new lead comes in, add it to my CRM and text me."
- "Sync two apps so new Shopify orders land in Google Sheets."
- "Which QuickBooks invoices are unpaid?"
- "Post this update to our LinkedIn company page."

The first two describe ongoing automations that react to new events. The last two are one-off jobs: one asks a question, and one publishes a post. For Gareth's shop, the Shopify example could be typed as written.